**A day-by-day record of group membership in the Claude apps gateway**

Which identity provider groups appeared in a developer's tokens on a given UTC day is something the Claude apps gateway tracks, starting with gateway v2.1.317. The record counts as PII. A row's clock starts on the day that it describes, and with default settings the hourly retention sweep lets it age out after 90 days. The `admin.identity_retention_days` setting changes that length. These daily rows make up the `principal_groups` table.